`content[0].text` reads a Messages API response by position, which is unsafe on Claude Fable 5.2 because `thinking` blocks come first in the content. Code written for Claude Opus 5 with thinking disabled should select content blocks by their `type` after migrating. The same workloads need a second check: `max_tokens` has to cover thinking as well as the response text, so revisit the value chosen when thinking was off.